To see when API keys were allowed or disallowed to perform sensitive Admin API requests in a Claude Console organization, read the Activity Feed of the Compliance API. A change to the Security page setting **Allow API keys to perform sensitive actions** is logged there. Look in `claude_organization_settings_updated` for an update named `api_key_sensitive_actions_enabled`.